**Theme sounds in the Code tab keep cutting out. Sometimes I only get the finish chime, sometimes nothing at all. What's going on?**

The Claude Desktop app holds back a Claude Code mod's theme sounds in three situations, and each has a simple way out.

While a permission prompt or a question from Claude is waiting, `cues.ask` is the only sound that can play; answer it to get the rest back. During dictation, a voice call, or a reply being read aloud, both the ambience (background sound) and all cues are silent until you end the speech. When the window doesn't have focus, only `cues.done`, the cue for Claude finishing a turn, can play; click in the window to restore everything. Your lone finish chime matches that last case.